A neighborhood tool-lending library sends pickup codes only to verified email addresses. Its members log in through signing in with Claude (a Beta Service that can change), and the server refreshes their tokens regularly. The developer needs a rule for keeping a "verified" flag correct over time, because ID tokens from a refresh omit the `email_verified` claim.

The rule relies on two values saved at each sign-in to the app: the `email` address, and whether that ID token included `email_verified`. After a refresh whose scopes include `openid` and `email`, the server compares the refreshed address with the stored one.

| Result of the comparison | Treatment |
| --- | --- |
| Same address | Treat it as at sign-in |
| Different address | Treat the new address as unverified |

A member verified at sign-in keeps receiving pickup codes until a refresh shows a different address.